Connectors, repositories, plugins, credentials and domains are kinds of access that a team may want Claude to have while working in Slack. Claude Tag lets them be collected under one name, with or without instructions for Claude, and then attached to a channel or a workspace, which is where Claude gets to use them. This named collection is a Bundle. Claude Enterprise organizations, and no others, can manage Bundles from code with the beta Claude Tag API.